Files that users add to a project can end up in `~/Documents/Claude/Projects` in Claude Desktop 20.24353.0 or later on third-party (3P), and anyone with whom the user shares the listed folder that holds them is able to read them. This happens when the administrator's folder allowlist includes `~/Documents` or `~/Documents/Claude` but omits `~/Claude/Projects`. In general, with that path omitted, the app uses `Claude/Projects` within a listed folder located in the user's home folder. The allowlist that decides this is `allowedWorkspaceFolders`.